The operations lead at a chain of dental clinics, Priya, asks her developer whether Zoom's phone API reaches beyond plain calls to texting, desk phones and emergency addresses.

The developer reads the tag names, the groups of operations, in the Zoom Phone API reference of the Zoom plugin, a partner-built Claude plugin in anthropics/knowledge-work-plugins. Call routing appears as Auto Receptionists, IVR, Call Queues, Call Handling, Routing Rules and Group Call Pickup. Messaging appears as SMS, SMS Campaign, SMS Consent and Fax. Emergency services are covered by Emergency Addresses and Emergency Service Locations. Devices have Phone Devices, Device Line Keys, Firmware Update Rules and Provision Templates. Other tags include Recordings, Voicemails, Reports, Dashboard and Zoom Rooms.

Each area Priya named has a tag, and the reference's "Endpoints by Tag" tables list the operations under each one.